To assess how long an adverse event lasted at each level of severity, a trial has to document every change in its severity. Intermittent events need their own detail, with onset and duration written down episode by episode. Both practices appear as example text, open to customization, in 8.3.4 (Time Period and Frequency for Event Assessment and Follow-Up) of FDA-Clinical-Protocol-Template.md, an asset of the clinical-trial-protocol skill in Anthropic's anthropics/healthcare repository.